**Two cases where API calls skip Anthropic's inbound addresses**

If an application's Claude requests are addressed to `claude.googleapis.com`, they reach Google Cloud's gateway first and are then forwarded to Anthropic; that setup is Claude Models on Google Cloud (Anthropic managed). If they are addressed to `aws-external-anthropic.{region}.api.aws`, where the workspace's AWS region fills in `{region}`, they land on AWS IP address ranges; that setup is Claude Platform on AWS. In neither case do the requests go to the inbound IP addresses that networks use to reach the Claude API directly.